**The shared `emptyDir` in a SPIRE-authenticated pod**

The `emptyDir` volume passes the identity token from the spiffe-helper sidecar to the application container in a Kubernetes pod that calls the Claude API. Both containers mount it at `/var/run/secrets/anthropic.com`. It is declared with `medium: Memory`, which means the bearer SVID (the JWT-SVID issued by SPIRE) never reaches the node's disk. The sidecar additionally has the host's SPIRE Agent socket mounted into it. The application container gets `ANTHROPIC_IDENTITY_TOKEN_FILE=/var/run/secrets/anthropic.com/token`.